A reader of an html-plan page may need to see the layout of folders and files. The html-plan skill (anthropics/claude-plugins-community) draws this from indented text, where indentation gives the nesting, `+` flags something new, `~` flags something changed, and anything after `#` is a short note:

```
server/src/
  + scheduled/     # all new
  ~ mail/send.ts   # called, not changed
```

These lines go in a `<script type="text/plain">` element inside the fallback block named `doc-tree`, which is for cases the main blocks do not cover.